A freelance front-end developer has been asked to add a panel to the Customer Support Agent, the Claude-powered support quickstart in anthropics/claude-quickstarts. She is deciding whether to write a class component and whether to bring in her favorite widget kit.

The repository's CLAUDE.md development guide settles both questions. Components in this project are function components that use React hooks, so a class component does not fit. Interface pieces come from the shadcn/ui components library, so she builds the panel from it. The guide also asks for TypeScript in strict mode with proper interfaces, which means describing her data shapes with interfaces. Formatting follows the ESLint Next.js configuration, and `npm run lint` is the project's lint command.